A tool call that Claude makes directly in Claude Code can go through unblocked when the hook meant to check it is too large to run. This happens to prompt hooks and agent hooks on `PreToolUse` that exceed 4,000,000 characters. Anyone hitting that ceiling should use a command hook for `PreToolUse`, because the character limit doesn't apply to command hooks.